**Serving schemas, logs and other browsable data over MCP**

Suppose a Model Context Protocol (MCP) server needs to expose a large schema, a set of docs or a config for Claude to browse. Or suppose it holds log files or live data that keep changing whatever happens in the conversation. More generally, "Claude decides to fetch" may simply be the wrong way to picture the integration. For each of these cases, the `build-mcp-server` skill in the `mcp-server-dev` plugin prefers a resource, meaning URI-identified data that the host reads, over a tool that Claude calls.